"What changed?" and "Where do we stand now?" are separate questions that a security tool may need answered about the Security posture page in claude.ai, which rates Claude settings against Anthropic's recommended controls. The first is answered by the changes that the page records, and the second by each control's current result. Both can be read programmatically through the Compliance API, provided that it has been enabled first.